# Porting guide: permission settings from Python to Java, PHP, C# and Go

A team that prototypes a Claude Managed Agents (beta) agent in Python and then moves it to another SDK language has to rename several fields. Take this Python starting point, in which one permission policy (the rule for whether a tool call can run) covers every tool in the agent toolset:

```python
agent = client.beta.agents.create(
    name="Coding Assistant",
    model="claude-opus-5-6",
    tools=[
        {
            "type": "agent_toolset_20260401",
            "default_config": {
                "permission_policy": {"type": "always_ask"},
            },
        },
    ],
)
```

Here `default_config.permission_policy` on the `agent_toolset_20260401` entry makes each call wait for approval. The table translates that field and the ones that an MCP connection adds.

| Python | Java, PHP | C# | Go |
| --- | --- | --- | --- |
| `default_config.permission_policy` | `defaultConfig.permissionPolicy` | `DefaultConfig.PermissionPolicy` | `DefaultConfig.PermissionPolicy` |
| `tools` | `tools` | `Tools` | `Tools` |
| `name` | `name` | `Name` | `Name` |
| `mcp_server_name` | `mcpServerName` | `McpServerName` | `MCPServerName` |
| `mcp_servers` | `mcpServers` | `McpServers` | `MCPServers` |

Two things deserve a check after the port.

First, confirm that the default configuration survived. Because `default_config` is optional, leaving it out still enables the agent toolset, but with the default policy `always_allow`, under which calls run unchecked. Amazon Bedrock treats the omission differently: a toolset sent with no policy gets `auto`, where the server decides on each call, or `always_ask` where `auto` isn't available.

Second, if the agent has an `mcp_toolset` entry, compare two strings. The value in `mcp_server_name` must equal the `name` of a server in the agent's `mcp_servers` array. In Go, that means `MCPServerName` matching a `Name` inside `MCPServers`.